**Q: Setting our OpenTelemetry collector in the custom manifest for Claude for M365. Do I just chain everything as query parameters, auth header too?**

Don't put the auth header in the query string. In a direct-provider deployment of the Claude add-ins for Excel, PowerPoint, Word, and Outlook (Amazon Bedrock, Google Cloud Vertex AI, Microsoft Foundry, or a gateway), you append the keys to the taskpane URL in your custom manifest, with `otlp_headers` after `#` so that the credential stays out of server request logs:

```text
https://pivot.claude.ai/?otlp_endpoint=https://otel-collector.example.com#otlp_headers=Authorization=Bearer%20<token>
```

Here `otlp_endpoint` is the collector's base URL, and `%20` encodes the space after `Bearer`. If your bootstrap endpoint response also sets one of these keys, its value overrides the manifest parameter.